**Q: We liked how the Cookbook's scheduled reviewer remembers its last run, so we want the same memory in our CI bot that approves or blocks pull requests. Good idea?**

No. A CI reviewer that gates pull requests needs a fresh session on every invocation. With the Claude Agent SDK, resuming a session loads the prior findings and everything the agent read before, and for a gate that carried context is a liability: old opinions should not steer the verdict on the pull request in front of it. The general rule is to start fresh whenever each unit of work should be judged on its own. Resuming suits jobs that compare against everything the previous pass saw.